Passing the Claude API's access check almost always settles whether a request may reach a model, but in rare cases the model server itself still denies the request afterwards. The developer then receives HTTP status 403, and the text that marks this server-side denial reads: `Access to this model requires an access grant your request does not have.`